**Updating drawn elements in the Zoom Layers API**

The Zoom Layers API, part of the Zoom Apps SDK, offers no in-place update for elements already drawn on its canvas. The Zoom plugin's reference in anthropics/knowledge-work-plugins puts the rule as "always clear + redraw": moving, resizing or adjusting an element means clearing it first and drawing it again afterwards. For a participant, the pair of calls is `clearParticipant` followed by `drawParticipant`.

```javascript
await zoomSdk.clearParticipant({ participantUUID: uuid });
await zoomSdk.drawParticipant({ participantUUID: uuid, x: 100, y: 200, width: 640, height: 480, zIndex: 1 });
```